A senior analyst under deadline has a draft that runs 27 pages with 22 charts, and he asks whether Claude will simply hand it over as close enough.

Under the initiating-coverage skill in Anthropic's anthropics/financial-services repository, it should not. Step 7 of Task 5 (Report Assembly) is a quality checklist with blanks for actual counts. The report must have 30-50 pages, 10,000-15,000 words, 25-35 embedded charts and 12-20 tables. His draft misses on both pages and charts. The report is ready for delivery only when every item is checked, and the instruction to Claude is explicit: "IF ANY ITEM FAILS, DO NOT DELIVER. Fix before proceeding."